**Worked example: first-week control settings on Claude Models on Google Cloud (Anthropic managed)**

An administrator has just finished setup for Claude Models on Google Cloud (Anthropic managed), which serves the Anthropic-run Claude API through a Google Cloud project. Setup created a new Anthropic organization, and the administrator is working out how two of its controls are switched on.

The first is the Compliance API. It is changed in the Claude Console: the administrator visits `platform.claude.com/data-controls/compliance` and finds the **Compliance API** toggle. This one goes to the top of the list for a practical reason. Any stretch with the setting off leaves a gap in activity events, and the gap can't be filled in later.

The second is customer-managed encryption keys (CMEK), which let the organization use its own Google Cloud KMS key. Here the Console is not the starting point. The sequence runs as follows:

1. The Anthropic account representative is asked to turn on CMEK for the organization that setup created.
2. The administrator opens the Claude Console.
3. The key is created, added, verified, and attached according to "Set up CMEK with Google Cloud KMS". For the Console portion, the right tab on that page is **Claude Platform**.

Attaching a key has a side effect worth noting in the team's runbook. Should the organization ever accept Anthropic's Business Associate Agreement (BAA) for HIPAA readiness, the presence of a customer-managed key on any workspace means that the emailed acceptance record might not be sent. In that case the BAA is downloaded from the **HIPAA compliance** card after acceptance.